**When to withhold a new key from an Agent Proxy**

Suppose some non-root login other than the proxy's own account has control of a proxy, for example because it can change the proxy's program, settings, or request hooks. An operator in that position should not hand the proxy a fresh key, and should not update it where it stands either. Both restrictions come from the in-place update rules for the self-hosted Agent Proxy in Claude Code, under which a new Agent Proxy key doesn't go to a proxy that another non-root account controls.